An IT lead at a mid-sized architecture firm is asked how many add-ons the staff have built for claude.ai. Some were published by the firm itself and others were made by individual designers for their own use, and she wants one inventory that covers both.

The Claude API answers this with its List Plugins endpoint:

```
GET /v1/organizations/plugins
```

It returns the Plugins created under the organization, newest first. A Plugin lives in a plugin marketplace, and there are two kinds: the organization's own marketplaces and members' personal marketplaces. List Plugins draws from both, so the firm's official Plugins and the designers' personal ones arrive in the same list. Because of the newest-first ordering, the most recently created Plugins appear at the top, which makes recent additions easy to spot.